"Our PRs doubled every 45 days. Here's how code review kept up" describes how the Claude Code team used a classifier to identify risky changes, based on the team's description of the product and risks. Anthropic's later summary in "The path to an AI-native SDLC" (December 17, 2026) notes that Claude Approvals, in beta at that date, can be used for this job. The team also made design choices such as starting to reduce the Claude Code CLI's startup path to isolate risk in smaller components.